**Questions and answers: webhook endpoints in the Anthropic Terraform provider**

These answers concern `anthropic_beta_organization_webhooks`, a data source in the public beta Anthropic Terraform provider that lists webhook endpoints in its read-only `items` attribute.

**Where do deliveries go?**
Each item's `url` attribute gives the HTTPS URL that deliveries are sent to. Its type is String, and it is marked Sensitive.

**How can I see which events an endpoint receives?**
Read `enabled_events`. It is a Set of String that names the event types delivered to the endpoint. The item's `id` attribute holds the ID of that webhook endpoint.

**Can Terraform turn an endpoint off or back on?**
No. An item's `state` reports whether deliveries are sent, with the value "enabled" or "disabled", and Terraform does not change it. Disabling an endpoint is done through the API, and so is enabling it again after the API has disabled it.

**Do I have to add a beta header value myself?**
The value `webhooks-2026-10-07` is always sent in the `anthropic-beta` header, with no configuration needed. The optional `betas` argument, a List of String, supplies extra header values on top of that one and the provider's own `betas`.

**Will every endpoint be returned?**
All items are fetched when the optional `max_items` argument is unset or 0. Otherwise that Number is the maximum number of items to fetch.